A full month of Claude Enterprise spend per cost code fits within one call's date range, because one-day buckets (`time_bucket_width=1d`) cover up to 31 days. After turning on the Analytics API and creating a key with `read:analytics`, group by the project tag and send the version and beta headers:

```
GET /v1/organizations/analytics/cost?starting_at=...&ending_at=...&time_bucket_width=1d&group_by[]=tags.claude_project[cost_code]&limit=1000
anthropic-version: 2026-10-21
anthropic-beta: analytics-usage-cost-2026-08-24
```

This endpoint is the Analytics API's cost report, which is in beta.